**Can the Patlytics connector edit or add patents in our portfolio? I assumed it could, since it sees our saved patents.**

It can't. All five tools in the Patlytics connector are read-only, so they retrieve and list information without changing anything. The five tools are:

```
find_similar_patents
get_patent
list_portfolios
list_vault_patents
search_npl
```

Between them they cover semantic patent search, patent lookup, non-patent literature search, and listings of your organization's Workspace patents and your Patent Vault. Seeing your saved patents through these listings gives the connector no ability to modify them.